**When exactly does a Managed Agents session emit `requires_action`, and is it my cue to start working?**

*Experienced with event loops, trying to cut latency on custom tools.*

It isn't the earliest cue. A Claude Managed Agents (beta) session emits `session.status_idle` with a `stop_reason.type` of `requires_action` when a tool call is still unanswered and the session has nothing else to do. The IDs of the calls waiting on you are in `stop_reason.event_ids`.

For an allowed custom tool call, you can send the `user.custom_tool_result` as soon as the `agent.custom_tool_use` event arrives. In a session without async tools, the `requires_action` idle event for that call is still emitted afterward. Your client can ignore it, since the call has already been answered.